**Silencing or configuring spans per client**

Switching OpenTelemetry spans off for a single Claude API client in PHP needs no separate flag. The Anthropic PHP SDK uses the same constructor argument for disabling tracing and for configuring it. Give it `false` and that client produces no spans; give it an array and the entries, for example `tracerProvider` or `traces`, set tracing options instead. The argument's name is `openTelemetry`.

```php
use Anthropic\Client;

$quietClient = new Client(openTelemetry: false);
```